**Steps to link an MSN account to Claude?**

Start in Claude on the web. Open Connectors, add the Microsoft 365 connector, and choose Personal account. The Connect Microsoft 365 dialog also lists Work or school account, but Personal account is the choice that Anthropic's changelog gives for your own MSN address. The same steps apply to Outlook.com, Hotmail, and Live accounts. This setup is available on the Free, Pro, Max, and Ultra plans without an admin. If you are on a Team or Enterprise plan, you won't be shown the Personal account option.